**Q: Token amounts can be huge or tiny. How do they get written on the arrows in a TRES transaction story diagram?**

The `tres-tx-story` skill in the TRES Finance plugin for Claude Code formats each arrow-label amount according to its size, in four tiers. Amounts of 1,000,000 or more use the `"1.2M"` style with one decimal. From 1,000 upward, an amount appears either like `"264K"` or as a comma-separated integer like `"12,233"`. An amount of 1 or more is rounded to at most 2 decimal places. Anything under 1 keeps up to 4 significant figures, for example `"0.033"`. The formatted amount is then joined to the token symbol to form the arrow's full label.